**Looking for a switch that doesn't exist**

Tomasz administers desktops at an engineering firm. He has searched the configuration for the keys that give staff a protected place to type site passwords and a prompt for human-verification checks, and he has found neither.

Those features are the secure sign-in form and the CAPTCHA card in Claude Desktop on third-party (3P), version 20.3155.0 or later. Neither has a setting of its own, because both come with the built-in browser. That browser is off by default. Tomasz sets `builtinBrowserEnabled` to `true` in the managed configuration, or turns the browser on from the Enterprise Admin Console if he manages the app there.

If Claude in Chrome, Anthropic's browser extension, is on too, Claude can also show the secure sign-in form for a site in the user's own browser. This works once the user's extension is a version that supports the form.